**Validation slice**

A validation slice is an optional third division of an eval, added to train and test when hill-climbing a Claude-powered app. It is scored every round and used to pick the winning round, which allows test to be held back until the end. The option suits large sets of about 150 or more cases where the final number should be untouched by round selection. Most evals do not gain enough from it to justify the extra bookkeeping.